**I'm writing my first MCP server. How do I tell Claude Code that one particular tool should be visible right away?**

Claude Code normally defers MCP tool definitions and loads them on demand through tool search. As the author, you can influence that per tool with the `"anthropic/alwaysLoad"` key inside the tool's `_meta` object. This `tools/list` entry requests upfront loading:

```json
{
  "name": "search_tickets",
  "description": "Searches the ticket tracker by keyword",
  "_meta": {
    "anthropic/alwaysLoad": true
  }
}
```

Treat the value as a request. Whoever adds your server to Claude Code has a server-wide `alwaysLoad` field in their own MCP configuration, and what they choose there can take precedence over what you put in `_meta`.